**Is the Java thread helper for Claude built with a builder like everything else? Can I pass it a plain string?**

Yes to both. With the Java SDK at 3.2.0 or later, you build a `ThreadCreateParams` and hand it to `client.beta().messages().thread(...)`. Each turn is then a call to `send` with your text:

```java
var thread = client.beta().messages().thread(ThreadCreateParams.builder()...build());
thread.send("Can I change the delivery address?");
```

Your settings go where the builder shows `...`. The helper drives message threads, a beta feature of the Messages API in which the server holds the conversation briefly and later requests upload only what is new. It sets the `message-threads-2026-08-12` beta header and creates the thread on the first turn. It holds the conversation only in memory, so save your own copy if it must outlive the process.